A managing director hands back a commentary slide with ten long points crammed into one box, several running to three lines and one ending with a lone word on its own line. The analyst wants concrete limits to edit against.

Anthropic's financial-services repository supplies them in the pitch-deck skill of its Pitch Agent plugin, under text density rules. A content box holds at most 6-7 bullets. Each bullet runs at most 2 lines. Parenthetical examples stay on the same line as the bullet or sit indented below it. Orphan words, meaning a single word alone on a new line, are not allowed.

Applied to this slide, the ten points come down to six or seven, each three-line bullet is trimmed to two lines, and the bullet ending in a stray word is reworded so no word stands alone.